Yusuf is tidying his fintech team's setup and wants to relabel a pipeline's sign-in rule "Prod Deploy Pipeline", with capitals and spaces as in his slide deck.

In the Claude API's Update Federation Rule endpoint, `name` is a slug: lowercase letters, digits and hyphens, 1 to 255 characters. The example response uses `prod-deploy-pipeline`, the form he needs:

```bash
curl https://api.anthropic.com/v1/organizations/federation_rules/$FEDERATION_RULE_ID \
    -H 'Content-Type: application/json' \
    -H 'anthropic-version: 2026-10-21' \
    -H "Authorization: Bearer $ANTHROPIC_API_KEY" \
    -d '{"name": "prod-deploy-pipeline"}'
```

The bearer value must be an OAuth access token with the `org:admin` scope; Admin API keys are not accepted. Names are unique within the organization, and a duplicate returns 409. On well-known shared issuers such as GitHub Actions, if the rule's stored `match` doesn't yet constrain tenant identity, even a rename must supply a conforming `match` in the same request.